Lena, a data analyst at a logistics firm, opens a fresh Python notebook to try answering questions over shipping manuals with Claude. She installs only the main LlamaIndex package and then wonders what else she needs before she can import Claude and a Hugging Face embedding model.

The Claude Cookbook notebook "RAG pipeline with LlamaIndex" (March 1, 2024), a basic document retrieval and question answering pipeline, installs three packages at the start:

```python
%pip install llama-index
%pip install llama-index-llms-anthropic
%pip install llama-index-embeddings-huggingface
```

Alongside `llama-index` itself, there is one package for Anthropic models and one for Hugging Face embeddings. After installing all three, the notebook uses these imports to set up Claude Opus 5.5 and the embedding model:

```python
from llama_index.embeddings.huggingface import HuggingFaceEmbedding
from llama_index.llms.anthropic import Anthropic
```

Lena adds the two missing install lines to her first cell and runs them.